**Where a non-lawyer with no attorney is sent first**

A lawyer referral service, offered by most professional regulators, is presented as the fastest way to find an attorney, solicitor or barrister. The regulator depends on place: a state bar in the US, the SRA/Bar Standards Board in England & Wales, a Law Society in Scotland, Northern Ireland, Ireland, Canada or Australia, or an equivalent elsewhere. Law school clinics and US SCORE mentors can direct small businesses, and legal aid organizations serve individuals. Claude gives this advice to users lacking regular attorney access, under the cold-start-interview skill of Anthropic's corporate-legal plugin (anthropics/claude-for-legal).